Every student, whatever the tier, gets the same glossary, the same sentence frames, the same task for finishing early and the same open-ended reflection question. The match is guaranteed by drawing each of these from one `shared` store, which meets rubric O5's requirement of Universal Design for Learning supports on all tiers. Teacher notes, look-fors and rationale are kept off the pages entirely. This describes `worksheet_group_a`, `worksheet_group_b` and `worksheet_group_c`, the English language arts student materials of the `k12-lesson-differentiation` skill.